# Lecture notes: drawing the map of a Claude application

Sketch any Claude Platform application as a map and label where each activity takes place. Several features are defined by their position on it.

**Inference and storage.** Data residency splits location in two. The place where model inference runs is controlled by inference geo, and the place where data rests in storage is controlled by workspace geo.

**MCP servers.** A Model Context Protocol (MCP) server may be remote or may sit in your private network. For remote servers, the MCP connector lets Claude call their tools and spares you from running an MCP client. For private ones, MCP tunnels make the link, and the arrow on your map points outward only: the connection is outbound, and no inbound ports are open.

**Browsers and desktops.** With the browser use tool, the webpages that Claude navigates, reads and interacts with are in your own browser environment. With the computer use tool, Claude gets screenshot, mouse and keyboard control of a desktop. Toolset classes in the Python and TypeScript SDKs wire either tool to a browser or desktop that you supply.

**Telemetry.** SDK tracing originates in your application, where the Anthropic SDK emits OpenTelemetry spans for every request it sends and every tool its tool runner runs.

**What the map cannot show.** Eligibility under zero data retention (ZDR) and HIPAA readiness is stated per feature. A location label does not settle it, and each feature's eligibility is looked up separately.